Managing certificates for an organization tunnel under `/v1/organizations/tunnels/{tunnel_id}/certificates` in the Claude API means using deprecated operations. A POST to that path creates a certificate and a GET lists them. A GET with `/{certificate_id}` appended fetches a single certificate, and a POST to `/{certificate_id}/archive` archives it. The beta reference calls these Create Tunnel Certificate, List Tunnel Certificates, Get Tunnel Certificate and Archive Tunnel Certificate, each labeled Deprecated.